Claude Haiku 4.5 (`claude-haiku-4-5-20251001`), Claude Opus 4.5 (`claude-opus-4-5-20251101`), and Claude Sonnet 4.5 think only when a request sets `thinking`, and their one thinking mode is manual extended thinking (`thinking: {"type": "enabled", "budget_tokens": N}`). Availability limits apply to two of them. Claude Opus 4.5 is deprecated on Anthropic-operated platforms. Claude Sonnet 4.5 is retired everywhere except Amazon Bedrock (`bedrock-runtime`).